The `thinking` parameter decides which kind of thinking Claude Mythos Preview does in a Claude API request. Left unspecified, it defaults to adaptive mode. Set to the type `"enabled"` and accompanied by `budget_tokens`, it requests extended thinking. The type `"disabled"` is not an option on this model: Claude Mythos Preview always thinks and answers that value with a 400 `invalid_request_error`.